**Write access rule for GitHub triggers on public repositories**

On a public repository, the GitHub trigger of a Claude Code cloud scheduled task requires write access from two people before a pull request event starts a session: the author of the pull request, and whoever caused the event, such as the person who added a label. Both must have write access to that repository. Cloud scheduled tasks, formerly routines, are in research preview, and an event skipped under this rule doesn't appear in the task's **History** list.